**Since the workflow script is locked down by an interpreter, the agents it starts have no tools or credentials either, right? This is on self-hosted Claude Managed Agents.**

No, the script and its agents have different access. In dynamic workflows (beta), the script runs in your server's process, where an interpreter blocks files, the network, other programs, environment variables, credentials and other sessions.

The agents that the script starts are another matter. They run as threads of the same session, and an agent defined by the script gets the tools, credentials and permission policies of the session's agent. If a script starts one agent for each of several hundred documents, every agent that it defines can use what the session's agent can use, under the same permission policies.